**Preventing runaway generation while letting an agent pace itself**

A team running nightly code reviews with Claude Opus 5.5 wants two things: an agent that winds down gracefully, and a limit that generation cannot pass. No single Claude Messages API setting supplies both. The pacing target is only a hint the model may exceed, so the firm bound on cost or latency has to come from a sensible `max_tokens`, which caps each request. The pacing half comes from `task_budget`, the beta advisory token allowance for the full loop, placed in `output_config` and enabled with the `task-budgets-2026-03-13` header. Set the two together.